**`always_ask` in create requests and session overrides**

`{"type": "always_ask"}` makes each call wait for approval. For a new agent in Claude Managed Agents on Amazon Bedrock (beta), it belongs in the request that creates the agent, on the toolset's `default_config.permission_policy` and on each `configs` entry naming another policy. A session that overrides the agent's tools needs those settings repeated in the override, since the override replaces the tools that the agent defines.